`graph_client_id` points the Claude Office add-in at a bring-your-own Entra app. The token then comes from the customer's app, so the `extension_c2995f31…_<key>` attributes registered on Anthropic's app do nothing. The admin has two options for per-user config. One is a bootstrap endpoint. The other is done for each key needed: register a directory extension on the customer's app named exactly as the config key, add it as an ID-token optional claim so it reaches the add-in as `extn.<key>`, and put the app's ID, without hyphens, into the `extension_…_<key>` name.